**EFS rules for products whose users can't prompt the model**

Enterprise Frontier Safeguards (EFS) keeps a dedicated set of rules for products in which the people using them have no way to prompt the model. A platform, meaning a company serving Claude to its own end customers from a Google Cloud project, applies those rules when it onboards end customers to that kind of product on Claude Models on Google Cloud (Google managed). EFS is a beta feature, called Preview by Google Cloud.